**Our Claude Code instruction files have piled up over months and I'm sure half of it is stale. Is there an automatic check, and will it rewrite my files behind my back?**

There is a check, and it leaves your files alone until you say otherwise. In a Claude Code session on v2.1.283 or later, with the bundled `/claude-api` skill enabled, run:

```text
/doctor prompt-audit
```

Claude reviews your instruction files, such as CLAUDE.md, for outdated or conflicting content. Problems it looks for include instructions written for older models, mentions of files or commands that don't exist, and files that contradict one another. The output is a report listing the findings along with proposed edits. Those edits are applied only when you ask Claude to apply them.